**Fitting a Claude call under a deadline in a PHP web request**

A PHP endpoint that must answer within 10 seconds can't count on a 5-second HTTP client timeout to keep its Claude API call inside that window. Each timed-out attempt is tried again by the PHP SDK, twice by default, which allows three waits of 5 seconds: 15 seconds, with backoff added. The general ceiling is the timeout multiplied by one more than the retry count, plus backoff. That retry count is `'maxRetries'` in `requestOptions:`, so the deadline calculation needs both it and the timeout.